"Capability over compensation" is the Model Context Protocol (MCP) design principle against adding permanent structure to work around model limitations that are likely temporary. Models improve faster than protocols evolve, so the limitation fades while the complexity remains. The principle is not a license to ignore today's reality: optional context that weaker models lean on and stronger ones ignore costs nothing.